A site reliability engineer is writing alert rules for a job that changes settings in his company's Claude organization. So far the job reports only "request failed", and he wants the alerts to say which failure occurred.

The Claude API's Update Compliance Settings endpoint, `POST /v1/organizations/compliance_settings` (beta), has two error codes of its own. Each appears as the value of `error.details.error_code` in the response body:

- `compliance_api_in_use`, with HTTP status 400. It can come back when a `disabled` request would turn off the Compliance API while the organization has a feature that requires it.
- `sandbox_egress_restricted`, with HTTP status 403.

These come on top of the general HTTP errors that any method can return. He therefore branches on `error.details.error_code` for the two specific codes and adds a default branch for every other failure.